**Reading `error.details.failed_checks`**

`error.details.failed_checks` holds a `message` for you to act on when activation of an External Storage (Anthropic's record of your Google Cloud Storage bucket) fails a check. It arrives from the Claude Admin API in a 400 error whose `error.details.error_code` is `storage_verification_failed`. Carry out every `message`, allow 10 minutes if you ran `terraform apply` again, and repeat the activate request. One exception applies: when a `message` tells you to create new External Storage, the new record is the one to activate. This flow is part of customer-owned storage in Enterprise Frontier Safeguards (beta).